An investor reviewing security startups asks a pointed question about one of them: what was it actually trying to build, and why did it need a language model at all? For Kai, the case study on claude.com gives both answers.

Kai's goal was to run every phase of the Continuous Threat Exposure Management (CTEM) cycle autonomously. CTEM covers identifying, prioritizing, validating, and remediating exposures, and Kai wanted it done as fast as attackers move and as accurately as a senior analyst. The obstacle was distilling intelligence from unstructured data at scale. That intelligence shapes how inputs are selected and enriched, how context is applied across millions of findings, and how outputs become remediation plans and mitigating detection rules. Kai therefore needed a model that could produce analyst-grade intelligence across millions of signals without sacrificing accuracy, and it selected Claude.